Three small chores sit on Yusuf's administrator list: get people off old Claude Code builds, clear local session history after a week, and point everyone to the code guidelines without another all-hands email. Each maps to one key in Claude Code managed settings:

```json
{
  "requiredMinimumVersion": "2.1.285",
  "cleanupPeriodDays": 7,
  "companyAnnouncements": [
    "Welcome to Acme Corp! Review our code guidelines at docs.example.com"
  ]
}
```

`requiredMinimumVersion` sets the lowest acceptable version; with this value, Claude Code refuses to start on anything older than 2.1.285. `cleanupPeriodDays` set to `7` deletes session transcripts and some other local data after 7 days. `companyAnnouncements` takes an array of strings and shows every user a message at startup. Yusuf picks his own values and deploys the JSON as `managed-settings.json`, through MDM, or through server-managed settings.